While wiring up customer onboarding for a network monitoring product, a developer copies a sample response as a template for the create request. She is unsure what to put in the fields about bans and program status.

She should put nothing there. On a Claude API user profile, the record that identifies one end customer's traffic, Anthropic sets three fields itself, and they stay out of the `POST /v1/user_profiles` request. They appear in the response:

```json
{
  "programs": {
    "cyber": null
  },
  "enforcement_status": "unrestricted",
  "enforcement_actions": []
}
```

`programs` gives the end customer's status in each Anthropic program that the API reports, such as the Cyber Verification Program under `cyber`. Attributing requests to a customer doesn't use it. `enforcement_status` and `enforcement_actions` show any restrictions or bans that Anthropic has open on the profile. Her code reads these values from responses and never supplies them.